**I'm about to do my first privileged login with the Anthropic CLI. Anything to note down before, or tidy up after?**

Yes: record which profile is active. When `ant auth login` names a profile, that profile becomes the active one, so logging in to a privileged profile leaves it active.

Before the login, list your profiles and find the one marked `*`:

```sh
ant profile list
```

Once the login is done, switch back to it:

```sh
ant profile activate <profile>
```

If nothing was marked, or the privileged profile itself was marked, activate another profile from that list. Only when no other profile exists should you run `env -u ANTHROPIC_BASE_URL ant auth logout --all`, which removes every profile and credential.